**Counting the messages in a tool runner's history**

Token counts show how large an agent's context has become, and a message count shows how many entries make up that context. To print that count per turn with the Anthropic Python SDK's beta tool runner, the November 24, 2025 Claude Cookbook tutorial on context compaction copies the runner's current history into a list during each iteration and takes its length. The history comes from `runner._params["messages"]`.

```python
# runner comes from client.beta.messages.tool_runner(...)
turn_count = 0
for message in runner:
    messages_list = list(runner._params["messages"])
    turn_count += 1
    print(f"Turn {turn_count:2d}: Messages={len(messages_list):2d}")
```